After turning on resumable turns in a résumé-review service, an engineer searches refused responses for the credit token that the old retry code used to forward, and considers adding a second lookup for it.

No second token is needed. On a request that enables Resumable Messages, a Claude API beta under the header `resumption-2026-10-08`, the resumption token replaces the fallback credit token and gives the same credit. When `stop_details.resumption.type` is `available_on_other_model`, the code reads `stop_details.resumption.token`, places it in `resumption.token`, and sends the retry within 5 minutes to a model that a fallback credit retry allows, without `fallbacks`.

Some refusals have the type `unavailable` and carry no token. The service can start such a turn again on another model, but that request gets no fallback credit. Cost estimates for a supported model such as claude-sonnet-5-5 should treat the two cases separately.